Three people at a bookkeeping startup share one Claude Code plugin that lives on GitHub. Creating and maintaining a whole extra repository just to catalog it feels excessive to Ines, the lead developer.

She can declare the marketplace, meaning the plugin catalog, without any hosted repository. An `extraKnownMarketplaces` entry with the `settings` type holds the catalog inline. Three rules apply. The `name` must match the marketplace key. The plugins must reference external locations such as GitHub or npm. Each plugin still has to be turned on separately in `enabledPlugins`, keyed as `plugin-name@marketplace-name`.

```json
{
  "extraKnownMarketplaces": {
    "books": {
      "source": {
        "source": "settings",
        "name": "books",
        "plugins": [
          {
            "name": "ledger-check",
            "source": {
              "source": "github",
              "repo": "startup/ledger-check"
            }
          }
        ]
      }
    }
  },
  "enabledPlugins": {
    "ledger-check@books": true
  }
}
```